**Background service exited before it became reachable. Do I need to restart it by hand?**

No. Each new attempt makes Claude Code start the background service again, that being the process that hosts background sessions. Look at the message first: if it quotes an error line from the service, that line names what stopped it, so fix that problem. Then open the session or dispatch it again.

To find out whether a service is up at this moment, run this from a shell:

```bash
claude daemon status
```

The error message itself ends by suggesting that same command.